**A session that keeps using memory after the admin change**

A user's session that was already open when an administrator disabled memory may go on using notes until it next starts. On Claude Desktop on third-party (3P) before 20.24353.0, that is how the `mcp__memory` entry in `disabledBuiltinTools` behaves. Version 20.24353.0 and later close the gap: as soon as the app has applied `mcp__memory`, the in-progress turn obeys it too. Only a command or upload that Claude started beforehand is left outside the entry's reach.